# Worked Example: A PostgreSQL Plugin Built with plugin-dev

Suppose a developer wants a Claude Code plugin that works with a PostgreSQL database. The README of plugin-dev, Anthropic's Plugin Development Toolkit, walks through this case with three requests, each handled by a different skill.

The developer first asks, "What's the structure for a plugin with MCP integration?" MCP stands for Model Context Protocol, whose servers connect a plugin to services. The plugin-structure skill provides the layout; its working examples are 3 plugin layouts, labeled minimal, standard and advanced.

Next comes "How do I configure an stdio MCP server for PostgreSQL?" The mcp-integration skill shows the configuration. It ships 3 server configurations, one each for stdio, SSE and HTTP.

The last request is "Add a Stop hook to ensure connections close properly." A hook is automation tied to a Claude Code event, here the Stop event, and the hook-development skill provides the pattern. That skill includes 3 complete hook scripts (bash, write validation, context loading).

Each skill's material arrives in stages through progressive disclosure. Its metadata, a concise description with strong triggers, is always loaded. The core SKILL.md, roughly 1,500-2,000 words of essential API reference, loads when the skill is triggered. Detailed guides, patterns and working code in the references and examples load only as needed. The README says this keeps Claude Code's context focused while deep knowledge stays available.

Throughout the build, the toolkit's portability practices apply: use `${CLAUDE_PLUGIN_ROOT}` everywhere for portable paths, use relative paths only, and use environment variable substitution.